**Q: Breakout folder is set up in the Agent SDK workshop repo. How do I launch it? Run `config.py` directly?**

Use the `./workshop` command instead. In the `anthropics/agent-sdk-workshop` repository, a breakout (an agent folder under `02-breakouts/`) runs with `./workshop breakout <name>`, where the name matches the breakout's folder. For a breakout at `02-breakouts/my-agent`, the command is:

```bash
./workshop breakout my-agent
```

Pass the folder name alone, as in this example, without the `02-breakouts/` prefix. The `config.py` file is the one you edit beforehand to pick tools and write a prompt. If you named your folder something other than `my-agent` when copying `extend/_template`, use that name in the command.